The Figma MCP server, which the Claude marketplace lists as its Figma connector, can extract design context from the layers of a Figma design. Its listing names three kinds of context that it pulls out: variables, components and layouts. The stated reason for extracting them is to ensure that builds adhere to design patterns.